**Making programs on a runner trust the Agent Proxy's CAs**

Adding the certificate authorities (CAs) of the self-hosted Agent Proxy (public beta) to a Claude Code self-hosted runner's system bundle is only part of the work. Programs other than git, Claude Code among them, also need settings that point at the certificates. A file containing the proxy's CA certificates goes in `NODE_EXTRA_CA_CERTS`. The complete system bundle, extended with those certificates, goes in both `SSL_CERT_FILE` and `REQUESTS_CA_BUNDLE`. When git on the runner is given its own CA file through `GIT_SSL_CAINFO` or `http.sslCAInfo`, put the interception CA in that file as well.